**Sparing a returning customer from repeating themselves**

"Hey, I'm back! I need a bag for work. Any recommendations?" says nothing about material, color or budget. Yet the shopping agent in a Claude Cookbook example from April 24, 2026 (default model `claude-sonnet-4-6`) answered with vegan-leather bags in earth tones under $200. It had opened `/mnt/memory/shopper-preferences/` first and found notes saved during the customer's earlier visit. That recall worked because both sessions attached one shared memory store, a Claude Managed Agents public beta feature whose API may change before general availability. With the Anthropic Python SDK, the new session reuses the store's ID in `resources`:

```python
resources=[
    {
        "type": "memory_store",
        "memory_store_id": store.id,
        "access": "read_write",
        "instructions": "This customer's personal preferences.",
    },
]
```